Where signed agreements are stored determines how a team adapts Anthropic's contract-renewal agent. A contract lifecycle management system with no public MCP (the README names Agiloft and Conga) calls for a custom connector and an updated MCP server block. A Google Drive folder is covered by `gdrive` together with the repo-reader's fallback search path. Agreements in iManage require `IMANAGE_MCP_URL` to be set and `imanage` switched to `default_config: { enabled: true }` in two files, `agent.yaml` and `subagents/repo-reader.yaml`. These options replace the Ironclad default in the Renewal Watcher template of anthropics/claude-for-legal.